Employees often have questions whose answers are particular to their own organization and are recorded in its internal knowledge bases and documents. On Claude Enterprise, that material can be connected to Claude, across various file formats and integrations, so that replies are specific to the organization. The feature that makes this connection is Enterprise Search.